To stop an existing vault credential from substituting its secret into request bodies, a developer using Claude Managed Agents (beta) does not need to restate the header setting. Updates to an `environment_variable` credential apply only the location fields they include, and an unmentioned field stays as it was. Sending `{"body": false}` thus disables the body location while `header` is untouched. This per-field merge is the update behavior of `injection_location`.